Eligibility for Enterprise Frontier Safeguards (EFS, in beta) on Claude Models on Google Cloud (Anthropic managed) depends on Anthropic's approval, and an organization without it applies first. EFS is for internal use only, unless Anthropic approves your company to offer it to your customers. It combines with the Cyber Verification Program but not with some other Anthropic access programs, so tell your Anthropic account team or Anthropic support which programs your organizations use.